`/cold-start-interview` is the setup skill of the litigation-legal plugin in the GitHub repository anthropics/claude-for-legal. Early in the interview it asks a branching question, "How do you work litigation?", and offers four answers: in-house managing a portfolio, at a firm as the associate or paralegal who produces the work product, solo or small firm running a caseload, or something else. The answer decides which parts of the interview run. It also sets defaults for /matter-intake, /portfolio-status and /oc-status, along with the vocabulary of every other skill in the plugin.